**I don't want to wait for the weekly cycle. Can I get a status request drafted for just one case today?**

You can. The `/oc-status` skill in the litigation-legal plugin of Anthropic's claude-for-legal repository may be run ad hoc at any time, not only on its weekly rhythm. Typing `/oc-status` runs it whenever you like. To limit it to a single matter, pass that matter's slug, its short identifier in the portfolio log:

```
/oc-status --slug=foo
```

Here `foo` stands for the slug of the matter you want. The result is one drafted status email to that matter's outside counsel.